A nightly job at a university department updates the secrets that its Claude Tag Bundles hold for outside services, and its log records only "403" or "409" when a run fails. The administrator on duty cannot tell one failure from another. The Claude API's beta Update Bundle Credential endpoint, `POST /v1/organizations/claude_tag/bundles/{bundle_id}/credentials/{credential_id}`, puts a specific code in the response body at `error.details.error_code`, so he adds that value to the log line.

With HTTP status 403, the codes are `api_key_scope_missing`, `claude_tag_writes_not_enabled`, `compliance_configuration_restricted`, `organization_level_scoped_api_key_required` and `remote_sessions_not_enabled`. With HTTP status 409, they are `credential_already_exists`, `credential_host_in_use` and `slack_channel_set_up_settings_conflict`. The endpoint also has its own set of 400 codes and can return the general HTTP errors, so the job logs the status alongside the code.